An internal operations bot written in Go already declares several Anthropic-defined tools with empty `{}` literals. Its developer now adds the feature that lets Claude search among tools, and out of habit writes another empty literal.

For tool search, that habit leaves a required value unset. Most Anthropic-defined tool structs in the Anthropic Go SDK have `constant.*` fields whose zero value marshals correctly. The two tool-search params, `ToolSearchToolRegex20251119Param` and `ToolSearchToolBm25_20251119Param`, have a `Type` that is a string enum, and the developer must set it. Each variant has its own constant:

```go
regex := anthropic.ToolSearchToolRegex20251119Param{
    Type: anthropic.ToolSearchToolRegex20251119TypeToolSearchToolRegex20251119,
}
bm25 := anthropic.ToolSearchToolBm25_20251119Param{
    Type: anthropic.ToolSearchToolBm25_20251119TypeToolSearchToolBm25_20251119,
}
```

The BM25 names contain an underscore before the date, and the regex names do not. The chosen struct is then wrapped in a `ToolUnionParam` with its matching `Of*` field.